**Writing a wrapper library that forwards Claude API calls. Which thinking-related parts of the request should I leave alone?**

Forward the `anthropic-beta` header and the `thinking.block_binding` setting exactly as the caller sent them. These matter on Claude models with preserved thinking, where a prefix check can fail a request whose earlier content has changed. Callers need `thinking.block_binding`, together with the `thinking-binding-controls-2026-08-01` beta in that header, to be able to choose `"drop_block"`, one of the ways to handle thinking that fails the check.

Treat the two as a pair. A request that keeps the setting after your code has removed the beta header gets a 400 error. Proxies and gateways should follow the same pass-through rule as libraries.